Who removes tool outputs that a self-hosted worker wrote to its logs while serving a Claude Managed Agents session? The operator of the worker does. Managed Agents is in beta, and under its shared responsibility model Anthropic has no visibility into what a worker does with session content after delivery. Arrival at the worker is the dividing line: from that moment Anthropic's data lifecycle controls no longer cover the content, and Anthropic cannot enforce data retention in your environment.